# Worked example: a deletion request

A company receives an email reading "delete my account" and runs it through the dsar-response skill, from the privacy-legal plugin in Anthropic's claude-for-legal repository. The skill handles Data Subject Access Requests (DSARs), including deletion requests.

**Whose request is it?** If the company is a B2B processor, the data subject is usually the end user of one of its customers. The skill has Claude check whether the customer should handle the DSAR, since many processor data processing agreements (DPAs) say "forward DSARs to the controller." Suppose the request is the company's own to answer.

**Who sent it?** The email came from the address on file. That match is usually enough for a low-risk request, and a request from a logged-in session would confirm identity. Deletion, however, is one of the two cases (with high-value accounts) that call for an extra check: a challenge question, phone verification or an ID document. The method set in the practice CLAUDE.md governs.

**Where is the data?** Claude goes through the systems list in that file and records what was queried, whether data turned up and what it was. The skill's table spans the production database, analytics such as Mixpanel or Amplitude, support tickets such as Zendesk, a CRM such as Salesforce or HubSpot, email marketing such as Marketo, logs, backups and third-party processors. Backups are usually exempt from deletion, and processors may have to be notified.

**Does anything stay?** Claude asks whether a specific legal retention obligation blocks deletion, whether an active litigation hold covers this person's data, and whether backup rotation or technical-feasibility accommodations need documenting, which must not become a general excuse. Before producing any record, it also asks whether other people's data needs redacting. Each exemption claimed is documented, because telling a regulator there was a legal obligation requires a citation.